The maintainer of an open-source coding-kata trainer ships sample conversations, recorded on Claude Sonnet 5.5 with the reasoning included. Learners continue them using their own Claude API accounts. The requests succeed, yet the recorded reasoning appears to play no part.

It plays none. Claude Sonnet 5.5's `thinking` blocks stay with the account that produced them, or with an account linked to it. When a different account sends such a block, it is dropped before the model sees it, and the request goes through without an error. Blocks produced by earlier models are not affected by this rule.

To have the reasoning used, a conversation must be continued from the producing account or a linked one. For the trainer, that means learners generate the opening turns under their own accounts, or the samples put anything essential in ordinary message text.